**Q: We're about to make a breaking change to our Experimental MCP extension. Since the identifier stays the same, how are peers supposed to notice?**

Use the `revision` string. SEP-3392, the Model Context Protocol's Extension Lifecycle process (created 2026-09-25), says an Experimental or Beta extension that makes a breaking change SHOULD add a `revision` string to its settings object, or increment it if one is already there, so that peers can detect a mismatch.

Two rules apply on the receiving side. If `revision` is absent, it means the initial revision of the extension. If a peer receives a `revision` value that it does not know, it SHOULD NOT enable the extension. This mechanism is defined for Experimental and Beta. For a Stable extension, behavior follows the core protocol revision that the two peers negotiate.